**Where do I create and revoke API keys for one particular Workspace in the Claude Console? And can I get a key back if I delete the wrong one?**

Use the API keys page at platform.claude.com/settings/keys. Selecting a Workspace in the Workspace dropdown menu narrows the list to that Workspace's keys. For a new key, click "Create key", enter a descriptive name, and click "Create key" again. To revoke one, find it in the list, click the ellipsis beside it, choose "Disable API key" or "Delete API key", and confirm.

A deleted key cannot be recovered. Deletion is permanent, so check that you have the right key before confirming.